The company header in the S&P Global tear-sheet skill (anthropics/financial-services) starts with a full-width navy banner carrying the company name in white. Beneath it sits a two-column table with no borders, no shading and 50% column widths. Company identifiers (ticker, HQ, founded, employees, sector) go on the left, and financial identifiers (market cap, EV or enterprise value, stock price, shares outstanding) go on the right. Each field is one line with a bold label and a regular value. Exact fields vary by audience, and the skill calls the two-column spread the single most important visual signal separating a professional tear sheet from a default document.